The maker of a science homework helper needs much faster answers and is considering two routes: have the model work less hard, or remind it that seconds are passing.

On Claude Platform, the first route is lowering effort. The second is the elapsed-time technique, a sentence saying time matters plus a clock added to each request. In Anthropic's measurements of a single Claude Opus 5.5 agent, going from `medium` effort to `low` saved more time and cost than the sentence and clock did, and it lost more score.

| Benchmark | Score change at `low` | Time on the typical task |
| --- | --- | --- |
| DRACO (deep research) | 13.3 points lower | 84% less |
| HLE (Humanity's Last Exam) | 3.4 points lower | 30% less |
| Physics set | 14.0 points lower | 47% less |

For a science product, the physics row shows a large loss, so `low` suits only cases where speed outweighs it.